A 42-character hex address beginning with `0x` could belong to Ethereum, Polygon, Arbitrum, Base, Avalanche, BSC or any other EVM-compatible chain, so the TRES contacts export marks it only as "EVM". Formats it does not recognize are marked "Unknown". Guessing from the address is necessary because TRES Finance's `accountTxsSummary` query does not supply a network field. These labels come from the best-effort network detection in the TRES Finance plugin's `tres-export-3rd-party-contacts` skill for Claude Code.